# Group settings and default settings for Claude Code, compared

The Claude API's beta organization endpoints treat Claude Code managed settings for a specific RBAC Group separately from the default settings. An RBAC Group is a group that organization members can belong to, addressed by `rbac_group_id`. The default settings are what members receive in `rbac_groups` mode when they belong to no RBAC Group in `rbac_group_order`, the organization's RBAC Group order.

| Task | One RBAC Group | Default settings |
|---|---|---|
| Read | `GET`, Get RBAC Group Claude Code Managed Settings | `GET`, Get RBAC Group Default Claude Code Managed Settings |
| Write | `POST`, Set RBAC Group Claude Code Managed Settings, which creates or replaces | `POST`, Update RBAC Group Default Claude Code Managed Settings, which sets or replaces |
| Remove | `DELETE`, Delete RBAC Group Claude Code Managed Settings | The same `POST` as for writing, with `null` |

The group operations use the first path below, and the default operations use the second:

```
/v1/organizations/claude_code/managed_settings/rbac_groups/{rbac_group_id}
/v1/organizations/claude_code/managed_settings/rbac_group_default
```

Reading and writing look alike on both sides, but removal differs. A group's settings are removed with the `DELETE` method, and that call also drops the group from `rbac_group_order`. The default settings are cleared through their update endpoint instead, by sending `null`. The paths differ in shape too, since a group path ends in an identifier and the default path takes none.